A product manager at a startup is planning a quarter of work on an AI feature. He has to decide whether to design around the weaknesses of the model he can use this week or to assume some of them will be gone by launch.

Ramp CTO Rahul Sengottuvelu gave his company's approach in Office Hours with Boris Cherny: "We've tried to build for what comes three to six months down the line, because when you're building for what's available today, it might already be too late by the time you ship."

He explained that Ramp often ended up removing scaffolding over and over because the model had outgrown the harness. He also set a limit: Ramp is not perfect at this, and it still needs to make the product work today, because otherwise it won't have a business.